**Reference card: async tools in Claude Managed Agents**

Async tools let an agent go on working and replying while its tool calls run.

| Item | Value |
| --- | --- |
| Status | Beta |
| Beta header | `managed-agents-2026-04-01` |
| Switch | `async_tools` set to `{"type": "enabled"}` when the session is created |
| Scope | The one session being created |

**Platforms.** Beta status holds on three: Claude Models on Google Cloud (Anthropic managed), Claude Platform on AWS, and the Claude API.

**Models by platform.**

| Model IDs | Claude API | Google Cloud (Anthropic managed) | Claude Platform on AWS |
| --- | --- | --- | --- |
| `claude-haiku-5-5` | Yes | Yes | Yes |
| `claude-sonnet-5`, `claude-sonnet-5-5`, `claude-sonnet-5-6` | Yes | Yes | Yes |
| `claude-opus-4-8`, `claude-opus-5`, `claude-opus-5-5`, `claude-opus-5-6` | Yes | Yes | Yes |
| `claude-fable-5`, `claude-fable-5-1`, `claude-fable-5-2` | Yes | Yes | Yes |
| `claude-mythos-5`, `claude-mythos-5-1`, `claude-mythos-5-2` | Yes | Yes | Not listed |

Fourteen models are supported in total, and eleven of them are listed for Claude Platform on AWS. The gap is the Claude Mythos family.

**Data handling.**

- *Zero data retention (ZDR):* Async tools are not eligible. Self-hosted Managed Agents under Legacy ZDR are the single exception.
- *HIPAA:* Async tools are not eligible, and the same holds for all Managed Agents sub-features.
- *Transcripts:* A session is a stateful resource, so its transcript persists until you delete it.